**Q: New to this. What's actually involved in running a Claude apps gateway for our Claude Code users?**

The work has three parts. First, you register an OAuth client in your identity provider (IdP), the system your developers sign in through. Second, you build the gateway's container and deploy it, for example on Kubernetes or Cloud Run. Third, you operate it day to day, which covers health checks, secret rotation, upgrades and security.

The gateway takes its options from a file named `gateway.yaml`, which it reads at boot. Before any of this, plan the network: Claude Code refuses to sign in to a gateway whose hostname resolves to a public IP address, so choose the gateway's address before choosing where it runs.